After an hour of troubleshooting, a home-network support agent has a conversation stuffed with stale router diagnostics and earlier reasoning. Its developer wrote a function that deletes old entries before each request and would rather retire it, provided the replacement stays within the zero data retention (ZDR) arrangement that the company has for the Claude API.

Context editing does this job. It is used through `context_management` on `/v1/messages` and offers two kinds of edit: tool use clearing and thinking clearing. The edits are applied in real time, and the feature is eligible for both Legacy ZDR and Enterprise Frontier Safeguards ZDR (EFS ZDR, in beta).

HIPAA readiness does not cover context editing. An organization operating under that arrangement must not send protected health information (PHI) through it, even when the request succeeds.